Setting up the hosted AgentMail MCP server, or fixing a problem with it, can involve installation, OAuth or API-key headers. The client might be Claude Code, Claude.ai, Codex, Cursor, ChatGPT, or some other MCP client that uses Streamable HTTP. For that configuration and troubleshooting work, the AgentMail plugin on the Claude marketplace includes the `agentmail-mcp` component.